**How the MCP tunnel setup component registers its CA (Claude Enterprise)**

*Curious what setup does under the hood to get our CA known to Anthropic. If I script the same call with a setup token, is the token all I send?*

The setup component adds its certificate authority (CA) through Anthropic's tunnel certificate API. That API is in beta, so the setup token alone isn't enough. Code that calls it with a setup token must also include this required header:

```
anthropic-beta: mcp-tunnels-2026-06-22
```

Copy the value exactly, date included. The setup token itself comes from an Owner, who creates it in claude.ai. It works for one MCP tunnel and lasts 1 or 7 days, so a script that holds on to it will need a new one after that.